Priya runs operations at a landscaping firm on the Claude Team plan. Months ago she built a crew scheduling tool in a Claude chat, and now she wants the office staff to use it. When she opens it and clicks "Share," the option she gets is "Share & copy link."

That button tells her the tool is a legacy artifact, meaning an artifact made in a chat that uses the older sharing controls. On Team and Enterprise plans, a link made this way opens only for users in her organization, and they must be signed in with their Team or Enterprise account. She clicks "Share & copy link," sends the link, and reminds everyone to sign in with the firm's Team account first. If she made the tool inside a project, the staff need access to that project too. They will also get that chat's attachments and files.